**What's the longest a dynamic workflow run can live, and who controls that clock?**

By default, a workflow run in Claude Managed Agents (beta) has a lifetime of 24 hours. The agent can give a run a shorter lifetime, but your client code has no way to set it. A run that outlives its lifetime ends with `result.error.type: "timeout_error"`.

Pausing is not a reliable way to buy time. A pause, whether it comes from the session budget or from your interrupt, might not stop the lifetime from passing, so a run left paused can still end with `timeout_error`. If you want a paused run's work, get it resumed well inside the window.